AI Fluency for Scientists (beta), a Claude Academy course, lists three abilities that learners gain by the end. They can get help analyzing sensitive data without sharing the data itself. They can ask for answers that are checkable because the code, assumptions and sources are shown. They can also hand off a whole workflow and test whether the result deserves their trust.